A script that starts work in a Claude Managed Agents session (beta) may have no use for what the send step prints, and redirecting it with `> /dev/null` throws that output away. The message itself can be written inline as YAML: under `events:` goes an entry of type `user.message`, and under its `content` goes an item of type `text` holding the prompt. With the session ID in `$SID`, Anthropic's `ant` CLI delivers it through `ant beta:sessions:events send`:

```sh
ant beta:sessions:events send --session-id "$SID" > /dev/null <<'YAML'
events:
  - type: user.message
    content:
      - type: text
        text: Explain the build steps
YAML
```